While taking over operations from a departing colleague at a travel agency, Lucía finds a handover note listing `ci-deploy-bot` among the identities in their Claude API organization. Nobody on staff goes by that name, and she wonders whose it is.

It does not have to be a person. In the Claude API, a service account is a named non-human identity within the caller's organization. It has a name of its own and an ID that starts with `svac_`.

To inspect it, Lucía can call Get Service Account, `GET /v1/organizations/service_accounts/{service_account_id}`, with the account's ID. The returned `BetaServiceAccount` object includes fields such as `name`, `description`, `created_at` and `created_by_actor_id` in the example response. The request needs an OAuth access token with the `org:admin` scope, obtained from `ant auth login --scope org:admin` or a workload identity federation rule. Admin API keys are not accepted.